**My own tool or Anthropic's schema: what changes?**

*If I swap my homemade shell tool for Anthropic's bash tool in the Claude API, can I delete my execution code?*

Keep that code. Your homemade tool and the bash tool are both client tools, so your application runs every call and returns the outcome in a `tool_result` block either way. The swap changes who supplies the schema, the description of the inputs a tool accepts. For a tool you define, you write it. For the bash tool, Anthropic publishes the schema and trains Claude on it. Four other client tools work like bash in this respect: memory, text editor, computer use, and browser use.